The portfolio cross-check is Step 2 of the `/demand-received` skill in the claude-for-legal litigation-legal plugin. It searches the matter log, `_log.yaml`, for three kinds of connection to an inbound demand letter. A direct match is a matter with the same counterparty. A type match is a similar matter type with this counterparty in the past, and closed matters count because they inform pattern. Subject overlap covers matters that might be the same dispute, for example the same contract, product, or project.